# Decision guide: which kind of isolated parallel work in Claude Code?

Claude Code can keep concurrent work apart in worktrees, which are isolated working copies of a repository. The right route depends on who drives the work and which version control system you use.

**You want to drive each session yourself.** Run `claude --worktree`, or `claude --worktree my_worktree` for a named one, and append `--tmux` to give it a separate Tmux session. Desktop app users check the worktree checkbox in the Code tab.

**Your code lives in Mercurial, Perforce or SVN.** These systems are not git, so define two hooks in `settings.json`, `WorktreeCreate` and `WorktreeRemove`. With those in place you get the same isolation.

**You have a large batched change and want to decide how it is split.** Define a subagent, a helper agent that Claude launches, and put `isolation: worktree` in its frontmatter:

```
# .claude/agents/worktree-worker.md
---
name: worktree-worker
model: haiku
isolation: worktree
---
```

Ordinary language is then enough to start the work: *"Migrate all sync IO to async. Batch the changes and launch 10 parallel agents with worktree isolation. Each agent should test its changes end to end, then put up a PR."*

**You have a large migration and want it fanned out for you.** Use `/batch`:

```
> /batch migrate src/ from JavaScript to TypeScript
```

The command first interviews you about the migration. It then spreads the job across however many worktree agents it needs, whether dozens, hundreds or more. Every agent works in isolation, tests what it changed and opens its own PR independently.